**Q: I'm new to this. Who can actually use the beta of the self-hosted Agent Proxy for Claude Code, and is there anything we need in place first?**

As Anthropic announced it on December 18, 2026, the beta of the self-hosted Agent Proxy for Claude Code is for eligible Team and Enterprise organizations that run Claude Code on self-hosted runners. It also needs Claude Tag to be set up. The proxy is a Linux program that you run in your own network so that Claude Code sessions can use your internal APIs and tools without being given your services' credentials. To get started, Anthropic directs organizations to the setup docs.